**The `append` key of a preset system prompt**

In the Python Claude Agent SDK, `append` is a key in the `system_prompt` dictionary of `ClaudeAgentOptions`. It adds custom text to the Claude Code preset system prompt selected by `"type": "preset"` and `"preset": "claude_code"`.

```python
ClaudeAgentOptions(
    system_prompt={"type": "preset", "preset": "claude_code", "append": "<text>"},
)
```

The Claude Cookbook vulnerability detection agent (April 22, 2026) puts `ENGAGEMENT_CONTEXT` there, a block stating that the work is an authorized defensive assessment of a self-contained, read-only target.